A contact at one of your customers signed up with a `gmail.com` address. Ignore that domain, like any personal email domain, and use the company's primary domain when checking whether the customer qualifies for zero data retention (ZDR) on Claude Platform. Also treat every legal entity as its own case, whether it's a subsidiary or a government agency. Without written confirmation from Anthropic, a parent's match doesn't cover related entities. Both rules govern matching against Anthropic's ZDR eligibility list.